The formatting toolbar in Claude Slides, Claude's presentation editor, floats over whatever is selected. With a free-standing object selected, meaning one that isn't positioned by the slide's layout, F6 takes you to this toolbar. There, Left arrow and Right arrow move between buttons, Home and End move to the first and last button, and Return or Space uses a button. Tab or Escape goes back to the object.